Ingrid consults on logistics projects and subscribes to Claude Max. A big contract might start next month, and she is tempted to prepay $700 for $1000 of extra use now, assuming she can get the money back or keep the balance indefinitely if the client walks away.

She should check both assumptions before buying. The purchase is a Claude usage bundle, meaning usage credits bought in advance at a discount, and bundle purchases are non-refundable. When a bundle expires depends on her plan and where she lives.

For Pro, Max and Ultra, expiration and refund details are in the Claude Help Center article "Manage usage credits for paid Claude plans." Team plans are covered in "Manage usage credits for Team and seat-based Enterprise plans." Ingrid could also begin with the $50 bundle, because several bundles can be bought in one month up to her $2000 limit.